A person who wants a quick current fact, a person who wants a hard problem reasoned through, and a person who wants a thorough multi-source report are served by different parts of Claude. The quick fact calls for web search, the hard problem calls for extended thinking, and the report calls for research. When a task needs both careful planning and broad information gathering, Claude can use research and extended thinking together.